The middleware for client-side fallback (beta) has two jobs once a Claude model refuses. First, it forwards the original request to the next model on the developer's list and keeps going until a model answers or no models remain. Second, it redeems fallback credit on the developer's behalf. The effect of that credit is on billing: a conversation that was already cached isn't charged as a second cache write when it moves to the fallback model.